**Q: My policy says `claude: approves` for `"**"`, yet Claude won't approve a pull request that edits `.gitattributes`. What am I missing?**

No rule will change that outcome. Under Claude Approvals, Claude doesn't approve a pull request that changes a `.gitattributes` file, a symlink, or a submodule pointer, whatever the rules in `.claude/approvals.yml` say.

Those three belong to the built-in list of protected files, which control how pull requests are reviewed. For the other protected files, such as the root `REVIEW.md` or a `CODEOWNERS` file, Claude can approve only under two conditions. A rule has to apply to the file, and a rule on `"**"` can count for that. Every rule that applies also has to say `approves`, so one applicable rule with `comments` is enough to hold Claude's approval back.